Guests of a wedding planner pick a venue from an interactive card in a chat, and Farid, the developer, has three wishes left. The AI model should learn which venue was chosen, a link should open the venue's website, and he wants logging while he debugs.

His card is an MCP App, an interactive UI served by a Model Context Protocol server, and the `App` class from `@modelcontextprotocol/ext-apps` covers all three. Its basic members are `connect()` for establishing communication with the host, `ontoolresult` for receiving tool results the host pushes, and `callServerTool()` for calling server tools. Beyond those, the class provides additional methods for logging, for opening URLs, and for updating the model's context with structured data from the app. That last kind suits the venue choice. Farid can find the methods in the full API reference at `https://apps.extensions.modelcontextprotocol.io/api/`.